`openssl req -x509` generates the dispatcher's certificate in a Kubernetes install of self-hosted Claude Managed Agents. The dispatcher serves it and sandboxes trust it. It uses an EC P-384 key, lasts 825 days, and is created under `umask 077`:

```bash
(umask 077 && openssl req -x509 -newkey ec -pkeyopt ec_paramgen_curve:P-384 -pkeyopt ec_param_enc:named_curve -nodes -days 825 \
  -subj "/CN=cma-dispatcher.cma.svc" \
  -addext "subjectAltName=DNS:cma-dispatcher.cma.svc,DNS:cma-dispatcher.cma.svc.cluster.local" \
  -keyout tls.key -out tls.crt)
```

The output goes into the TLS Secret `cma-dispatcher-tls` and, as `ca.crt`, the ConfigMap `cma-dispatcher-ca`, both in `cma`. Afterward, `tls.key` is removed locally.